Roofing contractors upload 2400x1200 drone shots to a quoting tool, and the developer wants to know whether Claude works on each shot at full size when it marks damaged shingles.

The answer depends on the model's image tier. Claude 4.7 and later models use the high-resolution tier, which allows a long edge of up to 2576 px and up to 4784 visual tokens per image. A visual token count comes from `ceil(width / 28) * ceil(height / 28)`, so a 2400x1200 shot costs 86 × 43 = 3698. That is under 4784, and the long edge is under 2576 px, so Claude 4.7 and later models do not resize it and the returned coordinates match the upload. Both limits apply: a 2576x2576 image meets the edge limit but costs 8464 tokens and is downscaled. Other Claude models use smaller limits.